A new clinic coordinator is standardizing how students close their letters and asks what the default signature block contains. In the legal-clinic plugin from Anthropic's anthropics/claude-for-legal repository, the `client-letter` skill's templates for routine correspondence end with a generic sign-off:

```markdown
[Student name]
Law Student, Certified Legal Intern
Under the supervision of [Supervising Attorney]
[Clinic name] | [phone] | [hours]
```

It gives the student's name, the title "Law Student, Certified Legal Intern", the supervising attorney after "Under the supervision of", and the clinic's name, phone and hours. The block tells the client that the signer is a student and who supervises them. Because the form is generic, the skill says to conform it to the jurisdiction's student practice rule, which can require particular disclosure language, before a letter is sent.